Every night, a cron job at a grocery delivery startup saves a copy of the add-ons Claude loads in Slack and compares it with yesterday's file. The developer who wrote it noticed a gap: something added at noon and removed by evening never shows up in the comparison.

Those add-ons are the plugins of a Claude Tag Bundle, which gives Claude tools in the Slack channels and workspaces it's attached to. The job reads them through the Claude Tag API, a beta available to Claude Enterprise organizations only. A read returns the Bundle's list in `plugin_ids`, so comparing two reads reveals only the difference between those two moments.

The platform keeps a record of its own. A plugin change records an event, which is one of the Claude Tag Activity Feed events. The developer can look up that event in the Activity Feed events reference and use it to follow plugin changes.